**Once I have a Bottleneck limiter, I can just wrap my existing Zoom create-meeting function with it, correct?**

Correct. The meeting-automation guide in the partner-built Zoom plugin for Claude applies a limiter from the JavaScript `bottleneck` rate-limiting library by passing the API function to `limiter.wrap`. Wrapping `createMeeting`, a function that creates a Zoom meeting, produces a rate-limited version, which the guide names `createMeetingLimited`. You then call `createMeetingLimited` in place of `createMeeting` so that meeting-creation calls go through the limiter's settings.

```javascript
const Bottleneck = require('bottleneck');

const limiter = new Bottleneck({
  minTime: 100,  // 10 requests per second max
  maxConcurrent: 5
});

const createMeetingLimited = limiter.wrap(createMeeting);
```